**`BetaManagedAgentsSessionThreadStatus`**

`BetaManagedAgentsSessionThreadStatus` is a Managed Agents type in the Claude API's beta sessions API. It represents the status of a session thread, meaning a thread that belongs to a session, and it takes one of four string values:

```
BetaManagedAgentsSessionThreadStatus = "running" or "idle" or "rescheduling" or "terminated"
```

All four values are single lowercase words: `"running"`, `"idle"`, `"rescheduling"` and `"terminated"`.